**How prompt caching changes the cost of repeated context**

Prompt caching is a Claude API cost-reduction feature aimed at context that recurs across requests, with a large document placed in the `system` prompt as the typical case. The initial request is charged at full cost. Requests that follow are charged far less for the portion that was cached. How much less depends on the model, since the price of a cache read is not the same for all Claude models.